Architecture Decision Records (ADRs), as the stakeholder-update skill in Anthropic's product-management plugin describes them, are documents that record important decisions for future reference, and the skill wants them short: "One page is better than five." It also says it is okay to document decisions that turned out to be wrong in hindsight. In that case the ADR gets a "superseded by" link.